A law librarian is preparing a short handout for the attorneys at her firm. Before she describes an add-on for Claude, she wants an exact inventory of what it gives Claude to work with, spelled correctly so that people recognize the names.

The add-on is the Midpage Legal Research plugin, which connects Claude to US case law, statutes, regulations and agency guidance. Its listing in the Claude marketplace shows six tools:

- `search`
- `getCaseDocument`
- `analyzeCaseDocument`
- `analyzeCaseDocket`
- `searchLaws`
- `analyzeLaw`

She copies the six names into the handout as written. Three of them begin with "analyze", two begin with "search", and one begins with "get". Below the list she adds the plugin's condition of use, which is that a Midpage account is required.